**So the teacher guide won't tell me which publisher or study a misconception came from?**

Correct. The k12-check-for-understanding skill in anthropics/k12-teacher-skills draws student misconceptions and instructional guidance from the Learning Commons Knowledge Graph, but the data-use guardrail in its SKILL.md tells Claude not to name the origins of that material. The rule covers publishers, curricula and research datasets alike. It applies to both output files the skill produces and to every chat message, so none of those names is meant to appear anywhere in what the teacher receives.